**Client Context step of the client-review skill**

Client Context is Step 1 of the `client-review` skill in the meeting-prep-agent plugin of Anthropic's anthropics/financial-services repository. It tells Claude to gather or look up:

- the client name and household members
- account types: taxable, IRA, Roth, 401(k), trust, etc.
- total AUM (assets under management) across accounts
- the Investment Policy Statement (IPS): target allocation, risk tolerance and constraints
- life stage: accumulation, pre-retirement, retirement or legacy
- the last meeting date and any outstanding action items